**Identity provider membership and sign-in after a Claude Enterprise domain claim**

An identity provider (IdP) is the system behind a company's single sign-on (SSO) login. When an organization on Claude Enterprise claims its email domain, the personal Claude accounts on that domain (Free, Pro, Max, or Ultra) close. After migration, users go to claude.ai, enter their work email, and are redirected to the company's login page. A user who is not in the organization's IdP won't be able to sign in to the Claude Enterprise workspace after migration.